**Log automatic strip-and-retry**

Some forwarding layers recover from a rejected Claude API request by removing thinking blocks and trying again for the caller. Done silently, this conceals the fact that the conversation history was edited. Any library, proxy or gateway with such recovery code should record each occurrence in its logs, so that the preserved-thinking 400 it absorbed remains visible.